**From Conflicts to Deadlines: Steps 4 Through 7 of a Clinic Intake**

The `/legal-clinic:client-intake` skill belongs to the legal-clinic plugin in Anthropic's claude-for-legal repository, which serves law school clinics where students work under supervising professors. Once the interview questions and cross-area issue spotting are done, four steps prepare the case for human review.

Step 4 is the conflict check. Claude is told to follow whatever process the clinic's CLAUDE.md configuration file describes and, at minimum, to examine three things: whether the clinic represents or has represented the opposing party, whether any related party poses a conflict for the student or clinic, and whether a positional conflict exists, meaning the case asks for something that would hurt another clinic client. The instruction is "Don't resolve the conflict — surface it." The flag goes to the professor.

Step 5 sorts the matter into one of four triage classes. Urgent covers a deadline in days, a safety issue, or imminent irreversible harm. Time-sensitive covers a deadline in weeks or ongoing harm that is not immediately irreversible. Standard matters have no immediate deadline and queue normally. May be out of scope marks an issue outside the clinic's practice areas for referral assessment. The label is a triage input and does not accept or decline the case.

Step 6 depends on the clinic's supervision style. Where CLAUDE.md enables a formal queue or configurable flags and a trigger appears, such as a mentioned deadline, a domestic violence indicator, or immigration status at issue, Claude notes the flag. A formal queue adds "QUEUED for [professor]." to the summary.

Step 7 requires a copy-paste-ready `/legal-clinic:deadlines --add` block whenever a deadline surfaces, sparing the student from retyping it into the deadlines skill. An intake with no deadline gets no block, and none is invented.